A parcel-tracking support bot has looked up a shipment because Claude asked for it. The Go developer now holds a status string and needs to return it so that it is tied to the specific request it answers.

On the Claude Messages API the answer travels in a `tool_result` block, which names its tool call through a `tool_use_id`. The Anthropic Go SDK builds that block with `anthropic.NewToolResultBlock(toolUseID, content, isError)`, which returns a `ContentBlockParamUnion`. The first argument is `block.ID` from the tool call's content block, the second is the result, and the third flags whether it is an error:

```go
toolResults := []anthropic.ContentBlockParamUnion{}

// while handling an anthropic.ToolUseBlock from resp.Content:
result := "Out for delivery"
toolResults = append(toolResults,
    anthropic.NewToolResultBlock(block.ID, result, false))
```

The lookup succeeded, so `isError` is `false`. Afterward the manual tool loop puts the collected blocks in a user message with `anthropic.NewUserMessage(toolResults...)`.